**Two users, one history lookup**

A service multiplexes several users, and two conversations resolve to the same key. Reasoning generated in the first then appears in a Claude API request for the second, preceded by messages that never produced it. Claude Haiku 5.5 and the other models with preserved thinking have each `thinking` block's `signature` checked against the system prompt, tools and prior messages, so the foreign block does not match and is dropped or fails the request. The fault lies in session handling: a block crossed from one conversation into another.